If an external key (a customer-managed encryption key configuration, named in `external_key_id`) is altered in the middle of being validated by a Create Workspace request, the Claude API responds with status 409. Resending the request to `POST /v1/organizations/workspaces` is the way to recover. The error code that marks this mid-validation change is `external_key_changed`.